**Q: Any training for admins on what we need to decide before deploying Claude Enterprise? My manager wants it written up.**

Yes. Claude Academy has a self-paced course for admins on the five decisions that shape a Claude Enterprise rollout. It also teaches how to record those decisions in a rollout plan, which suits your need for a written version. Because the course is self-paced, you can work through it on your own schedule. Look for "Make your rollout decisions" under "Start here" on the "Set up and govern Claude" page, next to the enterprise admin guide, which covers the four phases of an Enterprise plan rollout.